The cash-flow-snapshot skill in Anthropic's Small Business plugin carries a blunt warning: "QuickBooks summary fields lie." Before Claude quotes any total taken from a QuickBooks summary object, the skill directs it to read the shared file `../../shared/quickbooks-report-traps.md`. The remedy it prescribes is to total the individual rows or to use the detail call, so that the forecast does not depend on the summary figure.